Free users of a reading-recommendation app get `claude-haiku-5-5`, and subscribers get `claude-opus-5-6`. The developer handled declined requests only on the subscriber path, guessing that the smaller model never reports them, so a free user now and then sees an empty card.

Both paths need the check. A refusal response on the Claude API is a 200 response whose `stop_reason` is `"refusal"`, and twelve models support it:

- Haiku: `claude-haiku-5-5`
- Sonnet: `claude-sonnet-5-5`, `claude-sonnet-5-6`
- Opus: `claude-opus-5`, `claude-opus-5-5`, `claude-opus-5-6`
- Fable: `claude-fable-5`, `claude-fable-5-1`, `claude-fable-5-2`
- Mythos: `claude-mythos-5`, `claude-mythos-5-1`, `claude-mythos-5-2`

Since both of the app's models are listed, the fix is to move the `stop_reason` test into the shared code that every response passes through. An empty card fits a refusal that arrived before any output, when `content` is empty.